**I overwrote a memory that contained a token, so the token's gone now, correct?**

Not from the history. Claude Managed Agents memory stores (public beta) keep an immutable version for every change, so the earlier version still holds the token. Scrub a historical version by redacting it, the operation intended for leaked secrets, PII and user-deletion requests. In the Python SDK, with the affected `memver_...` ID in `version_id`:

```python
client.beta.memory_stores.memory_versions.redact(version_id, memory_store_id=store.id)
```

The HTTP equivalent is `POST /v1/memory_stores/{memory_store_id}/memory_versions/{version_id}/redact`. For a secret that has already been written, delete the memory and redact each affected version. Credentials, API keys and tokens should never go into a memory store, because memories are returned verbatim into later sessions; use vault `environment_variable` credentials instead.